AIG was exploring teams of purpose-built agents that could amplify what its underwriting teams can do, built and deployed with Anthropic's help, according to Anthropic's case study on the insurer. One scenario under consideration has four agents. The first takes in submissions and extracts data, the second checks risk against underwriting guidelines, the third benchmarks pricing against portfolio targets, and a collaboration agent pulls their work together. Underwriters would oversee every decision.